**Do I still append the assistant turn and tool results by hand, like in my old manual loop? I just moved to the SDK tool runner for Claude.**

No, drop that code. As long as you leave its messages alone, the tool runner (beta) in Claude's SDKs holds the conversation state itself. Whenever a turn includes tool calls, the runner adds Claude's assistant message plus any tool results to its own history and sends the next request. The first response without tool calls ends the loop.

Carrying over your manual appends changes this behavior: once your loop body modifies the message history, the runner skips its automatic append for that iteration and uses your state exactly as you left it.